Whatever a developer puts in `input_examples`, the optional array of example inputs on a Claude API tool definition, is included in the prompt alongside the tool's schema. There the examples serve Claude as concrete patterns for well-formed tool calls. They indicate three things: how to structure complex inputs, what formats to use, and when to include optional parameters. A `get_weather` example such as `{"location": "New York, NY"}`, for instance, shows a call that leaves out the optional `unit`.